**Waiting versions by origin and plugin type**

A waiting version in Claude Enterprise is stored but held back for its content scan, so members keep the version they had and `latest_version_id` differs from `served_version_id`. With content scanning on, waiting is possible in these cases:

- Unpinned organization-owned plugin: a version saved in claude.ai or stored by a Git synchronization might wait; if it does not, it is served at once.
- Member-owned plugin: versions from the same two origins can wait likewise.
- Pinned plugin: a version saved in claude.ai can wait too.